**What Claude Tag calls a Bundle's link to Slack**

When one Bundle is attached to one Slack workspace, or to one Slack channel, the Claude API represents that pairing as its own object. Each pairing involves a single Bundle and a single destination. In the beta Claude Tag API this object is the Bundle Target. Channels and workspaces are the two kinds of destination, though further kinds may be added.